**How big is the price jump from Opus to Fable? Finance wants a worked number.**

It's exactly double on both sides. Claude Opus 5.6, the model for long-running agentic coding and knowledge work, costs $4 per million input tokens and $20 per million output tokens. Claude Fable 5.2 costs $8 and $40.

Take a job that consumes 3 million input tokens and 1 million output tokens. On Claude Opus 5.6 that is $12 plus $20, or $32. The same token counts on Claude Fable 5.2 come to $24 plus $40, or $64.

Price is not the only thing to confirm. If your organization uses zero data retention, check the data retention requirements before adopting either of these models.